`Anthropic()`, the Anthropic Python SDK client constructed with no arguments, emits OpenTelemetry spans once a tracer provider has been registered through `trace.set_tracer_provider(provider)`. The `open_telemetry` constructor option does not have to be passed for this. A call such as `client.messages.create(...)` made after the registration is traced.

```python
from anthropic import Anthropic
from opentelemetry import trace

trace.set_tracer_provider(provider)  # provider: a configured TracerProvider

client = Anthropic()
message = client.messages.create(
    model="claude-opus-5-6",
    max_tokens=1024,
    messages=[{"role": "user", "content": "Hello, Claude"}],
)
```